Delegation depth in Claude Managed Agents (beta) multiagent sessions is capped at 1: only the session's coordinator hands work to other agents. The limit is enforced on the roster, the list of agents a coordinator may call. If a rostered agent has the `multiagent` field set itself, the coordinator's create or update request fails with a validation error. This holds for either `multiagent` type, and it holds even when the rostered agent has dynamic workflows disabled.